Claude User, whose role ID is `roles/claude.user`, is the middle of the three predefined IAM roles for Claude Models on Google Cloud (Anthropic managed). It starts from the read-only permissions of `roles/claude.viewer` and adds the right to create and change workspace resources. A holder can send messages and count tokens. A holder can also manage batches, files, skills and Claude Managed Agents resources. Like the other two roles, it is granted on the Google Cloud project.